# A Conversation About Majority Voting for a Chemistry Homework Solver

Two engineers are planning a solver on Claude Managed Agents (beta) that handles one student problem at a time.

**Ines:** Accuracy is the top requirement. I want three subagents to solve each problem and a fourth to pick the majority answer.

**Raj:** A roster of subagents, like a dynamic workflow run, is for work that splits into independent pieces. Three copies solving the same problem only redo one answer. An agent that takes problems one at a time should work out each answer itself, with no additional solvers, checkers, voters or auditors.

**Ines:** Then I'll move the vote into our backend and open a second session.

**Raj:** It counts the same there. A re-check loop, another session or another model call that checks the answer, votes on it or asks for a new one is still a second pass, and each pass multiplies the cost of every answer. Stressing accuracy more strongly doesn't change the advice.

**Ines:** Where does accuracy come from instead?

**Raj:** Give the agent the course documents and tools it needs. Tell it in the `system` prompt to check its own work before replying. Then raise its effort above the model's default, which is set on the model field as `model: {"id": ..., "effort": ...}`.

**Ines:** As high as possible?

**Raj:** On Claude Fable 5.2 and Claude Mythos 5.2, go above `high` only where we have measured a gain.

**Ines:** And if the customer explicitly requests a checker?

**Raj:** In that case we build it and tell them what it adds to the cost of every answer.